Claude Fable models (Fable 5.2, Fable 5.1, and Fable 5) are not part of the usage limits of a Pro plan or of a standard seat on a Team plan, apart from the limited-time Fable 5.2 launch offers. Users on these plans and seats run Fable models on usage credits from the start. Usage credits are pay-as-you-go and pay for usage beyond what a Claude plan includes.